A developer who wants to add collaborative browsing to a website, with sessions started by the customer, can find a walkthrough in Anthropic's knowledge-work-plugins repository on GitHub. That repository holds a partner-built Claude plugin for planning, building and debugging Zoom integrations, in the folder `partner-built/zoom-plugin`. Among the plugin's skills is cobrowse-sdk, and its reference titled "Cobrowse SDK - Get Started" covers integrating the Zoom Cobrowse SDK.